`ListenerContext`, the object that listeners in Anthropic's Email Agent Demo use to perform actions, provides seven email actions. Five take only an email ID: `archiveEmail`, `starEmail`, `unstarEmail`, `markAsRead` and `markAsUnread`. The other two, `addLabel` and `removeLabel`, take an email ID followed by a label name.

```typescript
await context.archiveEmail(emailId);
await context.starEmail(emailId);
await context.unstarEmail(emailId);
await context.markAsRead(emailId);
await context.markAsUnread(emailId);
await context.addLabel(emailId, "label-name");
await context.removeLabel(emailId, "label-name");
```